When pull request reviews are being skipped because of an organization-level budget, the fixes are on one page, claude.ai/admin-settings/usage. If the usage credits balance is empty, add credits there. If the organization's overall monthly spend limit is used up, raise it there. If the service's own monthly limit ran out, either wait for the next billing period to begin or raise the limit so that Claude Code Review resumes earlier.